**Route map: what sits under a Claude Managed Agents session**

Below `/v1/sessions/{session_id}`, the beta Sessions API for Claude Managed Agents groups its endpoints into events, resources and threads.

Events have three operations. The same path lists events with `GET` and sends them with `POST`, and a longer path streams them.

```
GET  /v1/sessions/{session_id}/events
POST /v1/sessions/{session_id}/events
GET  /v1/sessions/{session_id}/events/stream
```

Resources have five operations over two paths. On the collection path, `POST` adds a resource and `GET` lists them. On the path that ends in a resource ID, `GET` retrieves the resource, `POST` updates it and `DELETE` deletes it.

```
POST   /v1/sessions/{session_id}/resources
GET    /v1/sessions/{session_id}/resources
GET    /v1/sessions/{session_id}/resources/{resource_id}
POST   /v1/sessions/{session_id}/resources/{resource_id}
DELETE /v1/sessions/{session_id}/resources/{resource_id}
```

Threads also have five operations. In order, the routes below list a session's threads, get one thread, archive one thread, list one thread's events and stream one thread's events.

```
GET  /v1/sessions/{session_id}/threads
GET  /v1/sessions/{session_id}/threads/{thread_id}
POST /v1/sessions/{session_id}/threads/{thread_id}/archive
GET  /v1/sessions/{session_id}/threads/{thread_id}/events
GET  /v1/sessions/{session_id}/threads/{thread_id}/stream
```

Three details stand out when the groups are read together. Updating a resource uses `POST` on the resource's own path, so the presence of `{resource_id}` separates an update from an add. Archiving a thread is likewise a `POST`, sent to a path that ends in `/archive`. The two streaming routes are not parallel: the session stream ends in `/events/stream`, while the thread stream ends in `/stream` directly after the thread ID, with no `events` segment.